Inside a large desktop accounting suite, a plugin author adds a Claude-powered formula helper in Java. The host application owns the process-wide tracing setup, so the author has built a tracer provider of his own and wants to give it to his plugin's Claude client directly. He also wants to choose that client's content mode in code.

The Anthropic Java SDK accepts both OpenTelemetry settings on the client builder. The tracer provider, which creates spans, is a top-level option. The content mode is nested under `traces`:

```java
var envOptions = OpenTelemetryOptions.fromEnv();
var client = AnthropicOkHttpClient.builder()
    .fromEnv()
    .openTelemetry(envOptions.toBuilder()
        .tracerProvider(tracerProvider)
        .traces(envOptions.traces().toBuilder()
            .contentMode(OpenTelemetryContentMode.CONTENT)
            .build())
        .build())
    .build();
```

Both builders start from `envOptions`, which keeps the options that `fromEnv()` read. `OpenTelemetryOptions` and `OpenTelemetryContentMode` are imported from `com.anthropic.core.opentelemetry`.